**One call in my code, three requests in the proxy log**

*During a brief run of 500s, our outbound proxy showed three hits for every `client.messages.create()`. We have no retry code. Anthropic TypeScript SDK, default client.*

Those extra hits come from the SDK. Out of the box it retries certain failures up to two times, which makes three attempts counting the original. The failures it retries are:

- connection errors
- timeouts
- 408 Request Timeout
- 409 Conflict
- 429 Too Many Requests
- 5xx server errors

A 500 falls in the last group, so each call was sent once and then repeated twice before your code saw an error. The `maxRetries` option changes the count or disables retries, on the client or on a single request.